Tomás runs IT for a school district and built a small tool that posts notices into staff chat. On busy mornings the service starts refusing some of its requests, and he wants to know what to change.

His tool is being throttled, meaning that its requests are held back for exceeding a rate limit. The Zoom plugin, a partner-built Claude plugin in Anthropic's knowledge-work-plugins repository, covers this for Zoom Team Chat in the rate-limits reference of its team-chat skill. It recommends three remedies. The first is to add retries with exponential backoff, where the wait grows after each failed attempt. The second is to batch work where possible, grouping it together. The third is to avoid calling list endpoints repeatedly, caching their results so that a stored copy can be reused. The reference states no numeric threshold for Tomás to aim at, and it notes that limits vary by endpoint and account.